**Recovering a local Code session that didn't appear in Claude Enterprise**

Sometimes a user signs in to Claude Enterprise after Claude Desktop leaves a cloud provider and sees only some of their local Code sessions. Folder trust explains the split: sessions located in folders that Claude Code trusts on that computer migrate by themselves, while sessions in untrusted local folders wait. To bring the waiting ones over, the user marks the folder as trusted and then adds the sessions from the import page, found at **Settings > Privacy > Import** in Claude Desktop.